**Q: I thought the Anthropic Java SDK deprecated Claude Opus 4.1 back in April 2026, at the same time as Opus 4. Is that wrong?**

Yes, those were two separate deprecations. The April change was version 2.25.0 of the Anthropic Java SDK, released on 2026-04-14, which marked Sonnet and Opus 4 as deprecated. Claude Opus 4.1 was not part of that release. It was marked as deprecated in version 2.37.0 on 2026-06-05, about seven weeks later. An SDK version from 2.25.0 through 2.36.0 therefore includes the Sonnet and Opus 4 deprecation but predates the Claude Opus 4.1 one.